**Telling `"work"` from `"session"` in a work item**

Two `type` fields appear in the sample work item that the Claude API shows for listing an environment's work. The outer one reads `"work"` and belongs to the item. The inner one reads `"session"` and sits in the item's `data` object next to an `id`. That same item has `state: "queued"` and `metadata` of `{"foo": "string"}`.

```json
{
  "type": "work",
  "data": { "id": "id", "type": "session" }
}
```

The shortened item above comes from the example response of List Work Items (beta), `GET /v1/environments/{environment_id}/work`.